**Q: A colleague has "Rewind session to here" in the Claude Code VS Code extension, but I don't. What does it do, and why is mine missing?**

That option has two requirements: Claude Code v2.1.339 or later, and the **New Look** setting turned on. Check both.

It is one of the choices shown when you hover over a message in the chat panel and click the rewind button. **Rewind session to here** swaps your current session for a copy that stops just before the chosen message. Code changes are left intact. The later messages are still readable: open the original session under **Archived sessions**.